Priya maintains the program that drives a browser for Claude on a travel-booking assistant. After every click her code sends back two lists: the open tabs and "what changed". Most clicks change nothing, so her serializer writes `[]` for the second list.

That empty list is the wrong shape for the Claude Messages API (`POST /v1/messages`). A `browser_state` block sits inside the `tool_result` that answers a browser toolset member call, and its optional `state_changes` array reports tabs opened and download state changes during the call. The array holds at least 1 and at most 200 entries. When nothing happened, Priya leaves the field out completely, because "nothing to report" is never expressed with an empty list.

A quiet click looks like this:

```json
{
  "type": "browser_state",
  "tabs": [
    {"tab_id": "tab-1", "title": "Flights", "url": "https://example.com/flights", "active": true}
  ]
}
```